**Deserialization and request body changes in anthropic-sdk-java, April 2025**

Parsing in Anthropic's Java SDK improved on 2025-04-03, when datetime values began to be deserialized more leniently and union types more robustly. Developers also got a method for validating enums, plus a getter and a setter for the request body. ContentBlockDelta events were given schemas of their own at the same time. The version containing all of these changes was 1.1.0.